A meal-kit service's Claude Opus 5 support agent is unpredictable: it asks permission for one refund and issues the next unprompted, and simple delivery questions trigger a string of lookups. The developer suspects the prompt is arguing with itself.

Running `/claude-api prompt-audit` in Claude Code catches contradictory rules and scaffolding that fights the model. In Anthropic's support-desk example for Claude Opus 5, it flagged:

- a rule to confirm before every refund, against a rule to process every eligible refund immediately
- a complete recap, against a three-sentence maximum
- a `<scratchpad>` with "reason step by step," which is now a request parameter, not prose
- a mandatory 6-step procedure plus "investigate fully even when the ticket looks simple," which forced four tool calls on a "where's my package" ticket

The command proposes its edits as a diff, which the meal-kit developer can review against the refund policy the business wants.